**`target` of a Claude API federation rule**

`target` is the identity that tokens minted via a Claude API federation rule act as. When creating a rule, it is currently always a `service_account` target, with `service_account_id` giving the tagged ID of the service account. The `service_account_name` field is the account's display name at read time and is ignored on writes.

```json
"target": {
  "type": "service_account",
  "service_account_id": "svac_01SDCCSbTxrXDpWc1phhtcfK"
}
```